Breezing, according to its listing in the Claude marketplace, handles crypto accounting in four steps. It imports transactions from more than 70 blockchains and exchanges. It then prices those transactions in the user's base currency and computes cost basis and net gain or loss. Finally, it books journals to one of the accounting platforms it supports, which are Xero, QuickBooks Online and Bexio.